After a scheduled trigger goes through in Claude Managed Agents (beta), the agent's work takes place in a newly active session. Watching that work means tracking session events, either on the event stream or through webhooks. The link from the trigger to the right session sits on the deployment run, the record of that trigger attempt: a successful run carries `session_id`. Java developers read it as `sessionId`, PHP developers as `sessionID`, and those using C# or Go as `SessionID`.